**Q: I start every shift with a pile of Zendesk tickets and no idea where to begin. Can the Zendesk MCP Bridge plugin for Claude help me sort through them and report on what's going on?**

It is built for that kind of work. The Claude marketplace listing for Zendesk MCP Bridge names three capabilities that fit your situation. You can prioritize the tickets assigned to you, which helps you decide what to open first. You can investigate a ticket's conversations and its history. You can also create support summaries, and these are drawn from live ticket data. All three run through your existing Zendesk account and permissions, and you need to be enrolled in the Zendesk Bridge Open EAP to use the plugin.